Lucia administers the accounting systems at a manufacturer and has just linked the company's ERP so the finance team can stop exporting files by hand. The team lead asks her what Claude will actually fetch when someone requests a quarterly statement.

The financial-statements skill in Anthropic's finance plugin (knowledge-work-plugins repository) refers to connected tools through the placeholders `~~erp` and `~~data warehouse`. When either is connected, the skill tells Claude to pull three things. The first is trial balance or income statement data for the specified period. The second is comparison period data: prior period, prior year, and budget or forecast. The third is the account hierarchy and groupings used for presentation.

Those pulls supply the current figures, the figures to compare against, and the structure for arranging the lines. Lucia can point the team to the plugin's CONNECTORS.md file to check which tools are connected.